Whether an application runs on Microsoft Foundry, on either the Google managed or the Anthropic managed Claude Models on Google Cloud, on Claude Platform on AWS, on Amazon Bedrock, or directly on the Claude API, searching a tool catalog on demand is a stable capability. Users of bedrock-runtime need InvokeModel for it, since Converse is excluded. The capability, offered for Claude 4.5 and later models, is the tool search tool.